During a design review, a product designer asks an engineer to make the bot's buttons in Zoom Team Chat look different from one another: one blue, one red, one gray. The engineer needs to know what to type to get each color.

Button appearance comes from the `style` property of each item in an `actions` component, the card element that displays clickable buttons. The message card reference in the partner-built Zoom plugin (in Anthropic's knowledge-work-plugins repository) lists three styles. `Primary` produces a blue button, `Danger` a red button, and `Default` a gray button. All three names start with a capital letter as written there.

```javascript
{
  "type": "actions",
  "items": [
    { "text": "Approve", "value": "approve_500", "style": "Primary" },
    { "text": "Reject", "value": "reject_500", "style": "Danger" },
    { "text": "View Details", "value": "details_500", "style": "Default" }
  ]
}
```